**Tracking down a rejected setting in a scheduled task**

Finding the setting that kept a Claude Code cloud scheduled task from starting takes a manual pass, because the **Edit** dialog puts no mark on the one that was refused. Open the dialog from the menu beside the task's name on its detail page, then go through the triggers, connectors, environment, repositories, model, prompt, name, and anything else listed. In this research preview feature, the **History** warning that calls for this review is "The last run didn't start because some of its settings weren't accepted."